US-only inference, a setting on usage-based Claude Enterprise plans, reaches usage across all the Claude apps once it is turned on, including Claude Code and Claude Desktop. Inference means the model processing that occurs when Claude generates a response, and the setting keeps it on servers in the United States. Coverage extends past the replies that members see: background processing, such as conversation titles and memory, is included as well.